The Claude Haiku 5.5 system prompt for claude.ai and the Claude apps is public. Anthropic publishes it among the system prompts in the Claude Platform release notes, on a page dedicated to Claude Haiku 5.5. The page shows the text that this model uses in those products. It is a different document from the system card, which deals with safety evaluations and deployment decisions.